**The `billing:attribution` scope in Claude Platform OAuth**

`billing:attribution` is a scope in Claude Platform OAuth, a beta service whose endpoints and parameters can change. It creates a connection through which an app bills a customer's Claude organization for the Claude API requests that the customer directs the app to make. The authorization request's `scope` parameter carries it in one of two forms: `billing:attribution` alone, or `billing:attribution offline_access`. It replaces `org:billing_attribution`, which is deprecated.